During code review, a senior engineer at a publishing house notices that a colleague's script reads `id` from the reply it gets after removing a Claude spending cap. The same reply has a second field with a longer name, and the colleague asks whether the two mean different things.

They do not. The Claude API's Delete Spend Limit endpoint (`DELETE /v1/organizations/spend_limits/{spend_limit_id}`, in the beta organization section) returns both fields:

```json
{
  "id": "id",
  "spend_limit_id": "spend_limit_id",
  "type": "spend_limit_deleted"
}
```

The `id` field is deprecated, and `spend_limit_id`, the ID of the deleted spend limit, is the one to use. Because `id` always has the same value as `spend_limit_id`, switching the script over changes nothing about what it records. The reviewer asks for that one-word edit before approving.